**Four mistaken assumptions about the Claude Code Analytics API**

The Claude Code Analytics API is an Admin API endpoint that reports Claude Code usage. Plans built on it go wrong when they assume a wider scope than it has.

**"It sees Claude Code wherever Claude Code runs."** Its coverage stops at Claude Code usage on the Claude API, and other deployments are not tracked. Teams on Claude Platform on AWS look at the **Usage** page in the Claude Console instead.

**"Filtering on `customer_type` equal to `subscription` gives me the claude.ai subscribers."** The field takes the values `api` and `subscription`, yet all records, under either value, concern usage authenticated against your Claude Console organization. Sign-ins with a Claude subscription plan are attributed to a claude.ai organization and never reach these records.

**"Subscription usage can't be tracked at all, then."** Three tools track it, each with its own reach:

| Option | Plans |
| --- | --- |
| Claude Enterprise Analytics API | Claude Enterprise organizations only |
| Analytics dashboard in claude.ai | Team and Enterprise |
| OpenTelemetry export | Any plan |

The Claude Enterprise Analytics API also uses a different credential, an Analytics API key rather than an Admin API key. A company on the Team plan chooses between the dashboard and OpenTelemetry export, while a developer on Pro has the export.

**"It can drive a live wallboard."** The Claude Code Analytics API returns metrics aggregated by day and has no real-time output. When a display or alert must reflect Claude Code activity as it happens, consider the OpenTelemetry integration.